An attorney works at a company that develops its own AI product and also uses AI tools bought from vendors. On Tuesday she reviews the in-house product, on Wednesday a purchased tool, and she does not want the two sets of duties blended.

The `ai-governance-legal` plugin in Anthropic's claude-for-legal repository treats builder obligations and deployer obligations separately. Its setup interview asks whether the team is a builder, a deployer or both:

```
/ai-governance-legal:cold-start-interview
```

Because her company is both, the plugin's skills ask, in the README's words, "which hat you're wearing for each task." She answers builder for Tuesday's work and deployer for Wednesday's. The question is asked per task, so one answer does not settle the role for later work.